**Q: Judge step errors out in `/math-proof:siege`. What happens next?**

It gets one immediate retry. In the math-proof plugin's `/math-proof:siege` skill, the judge is the sub-agent that writes the questions for workers, reads their answers and keeps the ledger of proved, refuted and open claims. A judge step that comes back errored or interrupted is relaunched once, right away. If the same judge step fails twice in a row, the run stops and Claude is told to report where things stand. Failing covers two cases here: the step errors out, or it writes none of its files. This is stricter than the handling of workers, where losing one is treated as normal and the protocol carries on.